# Briefing: the incident mode of the legal plugin's `/brief` skill

**What it is.** The incident brief is one of three modes of the `brief` skill, alongside the daily brief and the topic brief. The skill generates contextual briefings for legal work and is defined in `legal/skills/brief/SKILL.md`, part of the legal plugin in Anthropic's anthropics/knowledge-work-plugins repository on GitHub.

**When it applies.** This mode is a rapid briefing for developing situations that require immediate legal attention. The skill's examples are data breaches, litigation threats, regulatory inquiries and IP disputes.

**How it is called.**

```
/brief incident [topic]
```

**What Claude is told to do.** The workflow has three steps. Claude first accepts the incident topic or description. It then rapidly scans all connected sources for relevant context, and finally it compiles an actionable incident brief.

**Where it looks.** Five kinds of source are listed, each with its own target:

| Connected tool | What the scan looks for |
|---|---|
| Email | Communications about the incident |
| Chat | Real-time discussions and escalations |
| Documents | Relevant policies, response plans, insurance coverage |
| Calendar | Scheduled response meetings |
| CLM (contract lifecycle management) | Affected contracts, indemnification provisions, insurance requirements |

**Timing.** The skill says that speed matters, and it directs Claude to produce the brief quickly with available information rather than wait for complete information.

**Caveat.** The skill assists with legal workflows and does not provide legal advice. An incident brief, like the other two kinds, should be reviewed by qualified legal professionals before being relied upon.